A placeholder rate in the Claude for Manufacturing plugin is a rate the person answering did not know, stored in the rates file together with its assumption:

```markdown
- **Labor rate:** placeholder 62.00/hr - assumed from the FY25 budget, not confirmed
```

The `quote-build` skill prices on it and labels every line it touches "placeholder rate — not confirmed". The gaps list names the placeholder but never gives its value. Once the real value is supplied, the rate becomes confirmed and the placeholder marker drops.